**My Ruby client has `timeout: 20`. Streams from Claude get cut at 20 seconds even while text is still arriving. I thought `timeout` only mattered for non-streaming calls?**

It covers streams too once you set it. In the Anthropic Ruby SDK, a `timeout` that you set on the client or in `request_options` also ends any stream that runs longer than that value. With `Anthropic::Client.new(timeout: 20)`, a stream from `anthropic.messages.stream(...)` ends when it passes 20 seconds.

If some streams need more time, give those calls a larger `timeout` in `request_options`. If your real goal is catching streams that go quiet, use `stream_idle_timeout` instead. That option limits the time with no data on a started stream, defaults to 5 minutes, and accepts seconds or `nil` for no limit.